Anthropic's "Building AI agents for financial services," published October 30, 2025, covers internal adoption of AI agents as well as customer trust. It notes that an organization already has change management processes for new systems and advises applying them to agents. Staff need to understand how agents work, when to trust their recommendations and how to escalate concerns. The article also advises framing the conversation around enhancement rather than replacement.